**Moving a long-form writer from the Claude API to Amazon Bedrock. Is resumption a drop-in, or is there homework first?**

There is homework first. Resumable Messages are in beta on Amazon Bedrock, Claude Platform on AWS, Claude Models on Google Cloud and Microsoft Foundry. On any of them, authenticate with that platform's credentials and learn its platform-specific rules before you start, because some of those rules prevent a lost resumption token or a higher cost. On Bedrock the feature isn't available in AWS GovCloud, and `bedrock-runtime` supports it through InvokeModel only, not Converse.

Authentication on the Claude API differs: requests can take their access token from an interactive CLI sign-in, and other credentials are available too. These checks apply even when the SDK resumes automatically.